Two weeks are blocked out in a salon-booking startup's schedule for "account connection paperwork" before it can attribute Claude requests to individual salons. The team runs one service on Claude Platform on AWS and another on Claude Models on Google Cloud (Anthropic managed).

That block can probably be dropped. A user profile represents an end customer, such as one salon, and its ID attributes requests to that customer. On both of these platforms, you create user profiles directly in your own organization on the platform, and nothing has to be linked first. The ID then goes in the `anthropic-user-profile-id` header.

The exemption applies only when the organization sending requests also created the user profiles. If the startup reuses profiles that another organization created, the no-link rule doesn't cover them, and the guidance for requests that return a `400` is the place to check.